**Is the first content block always the text?**

*My habit with the Anthropic Python SDK has been to grab the first item in `response.content` and read its text. Is that still safe for getting Claude's answer?*

No. A response from `client.messages.create` may begin with a thinking block, so the item in first position is not guaranteed to be text. Select blocks by their `type` instead. The Claude Cookbook transcription notebook, which runs on `claude-opus-5-5`, does it with this helper:

```python
def get_response_text(response):
    return "".join(block.text for block in response.content if block.type == "text")
```

The function keeps only blocks whose `type` is `"text"` and joins them into one string, which gives you the answer whether or not a thinking block leads the response.